Ranking, compressing and assembling context on the server, before any of it arrives at a coding agent, is meant to give that agent higher-quality input to reason over. This is the approach that the Unblocked plugin describes on the Claude marketplace. By its own account, Unblocked's single MCP (Model Context Protocol) server takes the place of a dozen such servers.